To cover the test with another audience on Keycloak, an administrator replaces the MCP server's URL with a different one in the mapper of every scope, not just one of them. The test agent of the self-hosted Claude Managed Agents deployment then calls a tool through the realm that accepts the deployment's workload authorization grants. Finding `did not accept` in that session's deployment log means a pass. Because the edit can stop any agent, repeat it after an upgrade only while no agent works. This check is the URL change test.